**Finding out how much an organization uses Claude Science**

An administrator who wants to know how widely members have adopted Claude Science has two options. One is to look at the numbers directly, which is what Analytics is for. The other is to retrieve usage through an API request, which goes to the Claude Enterprise Admin API. That second option requires an Enterprise plan.